A harness may need to move a cache marker, raise an output limit, adjust effort or alter how tools are selected in the middle of a session. On Claude models that run the preserved-thinking check, which invalidates thinking blocks after edits to `system`, `tools` or earlier messages, none of those adjustments trips the check. The fields it ignores are `cache_control`, `max_tokens`, `effort` and `tool_choice`.